**One bad host among dozens**

With up to 64 domains in a list, hunting for a malformed one by eye is slow. The 400 `invalid_request_error` from Claude Managed Agents (beta header `managed-agents-2026-04-01`) says where to look by giving the list's name and the entry's position. Counting starts at zero, so 0 means the first domain and 1 the second. For example, an IP address at the head of a web tool's allow list produces `allowed_domains.0: IP addresses are not supported; provide a plain hostname like "example.com"`.